Your laptop must shut down before a long Claude Code task will finish, and all the code and configuration for that task are already pushed to GitHub. In that situation, run the work as a cloud session, which executes on cloud infrastructure from a fresh clone of the repository. Both conditions matter. If the task also depends on a database on your laptop or an interactive sign-in such as AWS SSO, the cloud VM won't have it, and you need a way to leave the computer on. Access covers Pro, Max, Ultra, and Team plans, plus Enterprise users holding premium or Chat + Claude Code seats.